In the middle of drafting for one client, a solo attorney gets a call from a new one. He wants to set up the newcomer's file right away without being pulled off the work he has open.

The matter-workspace skill in the regulatory-legal plugin of Anthropic's claude-for-legal repository allows that. After the intake interview, `/regulatory-legal:matter-workspace new <slug>` writes `matter.md` from a template, seeds `history.md` with a single "Opened" entry and creates an empty `notes.md`. The slug is the matter's short name.

The skill tells Claude not to switch to the new matter automatically. Claude is to ask this question:

"Want to switch to `<slug>` now? (`/regulatory-legal:matter-workspace switch <slug>`)"

The attorney can decline, keep his current matter active and run the switch command when he is ready.